**Artifacts excluded from "Anyone with the link"**

"Anyone with the link" lets anyone who has a Claude artifact's link open it, including people outside your organization, but two kinds of artifact can't use this option. The first kind is an artifact that connects to other websites. The second is an artifact with an uploaded file that's still being checked or that didn't pass the check.